A consultant named Tomasz is writing handover notes for a client whose infrastructure code looks up a team's access group in its Anthropic organization. He wants the notes to list exactly what the lookup returns, so that the client's staff know which values they can use.

The lookup is the `anthropic_rbac_group` data source in the Anthropic Terraform provider (`anthropics/anthropic`, public beta), which reads one RBAC (role-based access control) Group. Its schema lists six read-only attributes:

- `id` is the ID of the group.
- `name` is the group's name.
- `role_ids` lists the RBAC Role IDs attached to the group.
- `source_type` tells how the group was created.
- `created_at` is the timestamp of the group's creation.
- `updated_at` is the timestamp of its last update.

Tomasz adds that all six are read, never set, in the configuration. The only value that staff supply is the required argument `rbac_group_id`.